**Added plugin (Claude Tag Bundle updates)**

An added plugin is one that the Bundle doesn't already hold, and it is the only kind that the Claude Tag API checks during a plugin update. If an added plugin fails the conditions for adding, the request returns `400` with `plugin_not_available` and nothing from that request is stored. Organizations with restricted changes might be unable to add any plugin at all. The Claude Tag API is in beta and serves Claude Enterprise organizations only.